**Deleting the storage destination ends Draining**

Deleting the storage destination is how you end the **Draining** status of an Enterprise Frontier Safeguards (EFS) bucket. EFS is a beta feature of Claude Platform. A customer-owned Amazon S3 bucket shows **Draining** in the Claude Console's **Storage destinations** list once it has been taken off every workspace. While that status shows, keep the bucket and keep Anthropic's access to it. Claude Platform on AWS is the exception to the delete: there the bucket stays **Draining**, so plan on keeping the bucket and the access.